During long board meetings, a nonprofit's note-taking bot drops out partway through with the message "Keep-alive timeout". The volunteer who maintains it wonders which setting to change.

That depends on the cause, says the RTMS Bot guide in the partner-built Zoom plugin, found in Anthropic's knowledge-work-plugins repository. An RTMS (Real-Time Media Streams) bot sends keep-alive pings on its media WebSocket while it receives audio, video, transcription, share and chat streams.

The guide pairs each cause with its own setting. If the problem is network congestion, increase `keepalive_timeout_ms`. If the server is overloaded, increase `keepalive_interval_ms`. The two names look alike, so the volunteer should first work out whether the network or the server is struggling and then raise the matching value.